Choosing among Anthropic's tools depends on the task. A quick factual question or some conversational thinking suits Claude.ai, the lighter-weight option. Production code spanning a repository belongs with Claude Code. Work that draws on files and context across tools is where Claude Cowork is best. This division of labor is Anthropic's own, set out in the Claude Cowork Product Guide as advice on when to hand work off.